**Q: We're on Claude Enterprise and I'm automating our admin work. I'd love to push a default spending cap for each group, and one for the whole company, through the API. Can the spend limits endpoint handle that?**

It can't. For a Claude Enterprise organization, the seat-tier, group, and organization-level default spend limits are configured in claude.ai. The Claude API's beta Set Spend Limit method (`POST /v1/organizations/spend_limits`) lets an Enterprise organization set only `user` limits, which cap metered spend for a single member identified by `user_id`.

The endpoint does have an `organization` scope, but it is for Claude Console organizations, and an Enterprise organization that sends it gets HTTP 400. Configure your defaults in claude.ai and script the per-member limits.